Copying an address out of a contacts app usually brings the name along with it. That is how `Clinic Ops <ops@example.com>` landed in the settings of the self-hosted Claude Managed Agents server at a physiotherapy booking service, where a developer was setting up emails about flagged agent sessions. The server log answered with a message containing `must be one plain email address`.

The server wants the bare form `local@domain`, with no display name. She deletes the words in front and the angle brackets, which leaves this:

```
ops@example.com
```

Then she restarts the server, the step that follows any settings fix. The `check-mail` command also shows mail settings errors, which gives her a place to look besides the log.